Anthropic's "Model cards" page works as a directory of links inside the Claude Platform docs. Each entry points to a system card or a model card, the two names used for documents that describe Claude models in detail. The entries run from the Claude 2 Model Card up to the Claude Opus 5.6 and Sonnet 5.6 System Card. The page's address is https://platform.claude.com/docs/en/resources/overview.